**A turn that begins without any message**

After an unpause on a self-hosted Claude Managed Agents server, a session may start working though nobody wrote to it. The ending of one of its workflow runs can cause this, and a time limit expiring is one such ending. The safeguard comes before the unpause: end the runs in every session, then confirm that none of them still appears among the open runs.